A developer tries a beta feature on the Claude API before the organization has been enabled for it and expects a "forbidden" reply. The reply is a 400, triggered by the value in the `anthropic-beta` header. The developer next names a model outside the organization's access, and the reply is normally a 404. Neither attempt produces the status that the developer had in mind, 403 Forbidden, even though missing access is the root of both failures.